**Since our admin set up team billing on Claude apps gateway, plain `claude` gets refused. It used to just work. What am I missing?**

You need to name your team's model when you start. If the gateway pins your team to team-specific model ids through `availableModels`, a Claude Code session launched without `--model` runs the default model, and the gateway refuses that model for you.

Pass your team's id at launch:

```
claude --model platform-claude-opus-4-8
```

That id is an example for a platform team; a data team might use `data-claude-opus-4-8`. Ask your admin for the one defined for your team under `models` in `gateway.yaml`. The id maps to your team's Amazon Bedrock application inference profile, which is how AWS billing assigns the spend to your team.